**Batch tool pattern for Claude: what are the steps?**

There are four, as laid out in the Claude Academy course "Claude with Google Cloud's Vertex AI". A batch tool is a developer-defined tool that takes a list of other tool calls.

1. You define a batch tool schema that tells Claude it can run multiple other tools in parallel.
2. Claude calls the batch tool with a list of tool invocations rather than calling each tool directly.
3. Your code processes that list and executes each tool call.
4. You return the combined results to Claude.

Only the second step belongs to Claude. The schema, the execution and the returned results are all your application's responsibility.